**Summary plus new user turn: a client-side compaction pattern**

The summary-plus-new-turn pattern is one way to compact a Claude Fable 5.1 conversation in application code. The whole history is replaced by exactly two things: one summary message and the new user turn. Nothing else is kept. Because no thinking blocks survive the replacement, none can fail the Claude API's prefix check, which requires everything before a thinking block to be unchanged. Claude Fable 5.1 then thinks afresh on the compacted conversation.